**Nothing was noted: falling back to the default retention**

If you recorded no workspace retention value during a self-hosted Claude Managed Agents restore, delete the setting from `.env` to get the default, or keep Kubernetes at its default of `0`. A recorded value goes into the running release's files. Either change waits until the usual limit has elapsed since the restore (some older releases also need another upgrade) and until unpaused sessions have their idle time reset, because longer-idle ones lose `/workspace`. `docker compose up --build -d` applies it and stops running sandboxes; Kubernetes uses `helm upgrade` on the sandbox chart. The settings are `CMA_SANDBOX_WORKSPACE_KEEP` and `dispatcher.retentionDays`.